Agents at a travel agency rename their Claude chats with a tour code at the end, and a script tries to parse those titles to total spending per tour. Typos break it weekly. The developer wants agents to put a real label on standalone chats instead.

Chat and session tags do this, and an owner has to switch them on for the tag. On the tags page in claude.ai (https://claude.ai/admin-settings/tags), the owner sets the tag's **Chats and sessions** setting to **Optional** or **Required**. Members can then tag a chat or session that isn't in a project.

A tag configured this way is one of the prerequisites for a Usage and Cost Analytics API report with chat and session tags, along with access, a tag key and an Analytics API key. Such reports are in beta for eligible Claude Enterprise organizations.